**Bounding what a command consumes and recording what it did**

Isolation in a container or virtual machine is the starting point for securing Claude's bash tool (`bash_20250124`, Claude API), and two further needs remain. One is accountability, met by logging each command and its output for later audit. The other is a ceiling on consumption, since a data-processing script or a build uses processor time, memory and disk space on infrastructure you operate. The application puts limits for all three on the shell process, for example with `ulimit`.